Verification of an AWS KMS key in Claude fails if the organization condition has been removed from the key policy. With customer-managed encryption keys (CMEK), the statement that grants Anthropic's role `kms:Encrypt` and `kms:Decrypt` must carry a `StringEquals` test filled in with the Anthropic organization ID:

```json
"Action": ["kms:Encrypt", "kms:Decrypt"],
"Resource": "*",
"Condition": {
  "StringEquals": {
    "kms:EncryptionContext:anthropic:org_uuid": ["<ORGANIZATION_UUID>"]
  }
}
```

The organization ID takes the place of `<ORGANIZATION_UUID>`, and the condition key to keep is `kms:EncryptionContext:anthropic:org_uuid`.